If the API is at capacity and answers Claude Code with `529` overloaded errors, the retry backoff begins at 500 milliseconds by default. Starting from a bigger delay stretches the retries across more time. Accepted values are whole numbers between 500 and 32000 in plain digits, so `100` or `2s` would count as leaving the variable unset. On Claude Code v2.1.292 and newer, the starting delay comes from the environment variable `CLAUDE_CODE_OVERLOADED_RETRY_BASE_DELAY_MS`.

```json
{
  "env": {
    "CLAUDE_CODE_OVERLOADED_RETRY_BASE_DELAY_MS": "4000"
  }
}
```